**Q: Outline of the binder-gauntlet dossier?**

The dossier template in binder-gauntlet, the miniprotein binder design skill in Anthropic's life-sciences GitHub repository, has ten numbered sections, and the count starts at zero:

0. Summary
1. Binding evidence beyond the objective
2. Function
3. Specificity and species cross-reactivity
4. Robustness
5. Native context
6. Developability
7. Interface metrics
8. Candidates set aside
9. Not checked, and why

The last two sections account for rejected candidates and for checks that were never run. A per-design CSV accompanies this markdown dossier, and each section closes with what it does not establish.